**Explaining a sudden drop in screened prompts**

Traffic to a cinema chain's prompt-screening server fell overnight. The developer who runs it suspects a colleague exempted a group of staff, and the team's shared change notes are blank.

The server is connected through Inference hooks, which let a Claude Enterprise organization hold prompts and tool calls for an allow or deny verdict. Editing the exclusions, the custom roles left out of inspection, requires identity management permission, which narrows who could have done it.

The organization's Activity Feed holds the record. Exclusion-list edits appear there as role permission changes, so the developer should look for these activities:

- `rbac_role_permission_added`
- `rbac_role_permission_removed`

A switch of the **Inspect** setting, or an edit to the inspected roles under **Only selected roles**, could also reduce traffic. The Activity Feed records those changes too.